**Worked example: a consultant publishes a client presentation with the Send plugin**

Consider a consultant who has finished a study and needs to show the client a plan. Consultants are among the users that the Send plugin's Claude marketplace listing addresses: it says they can document findings, prepare recommendations, build client presentations of plan details, and draw charts and graphs for technical reports. It makes parallel claims for sales teams, who can prepare request for proposal (RFP) responses, technical presentations, product documentation and price quotes, and for founders, who can produce communications, offering documents and marketing materials.

1. The consultant asks Claude to build the presentation as HTML. Slides, docs, proposals, presentations, visuals, explainers and diagrams are the formats the listing names. It also says PowerPoint (PPT) and PDF artifacts can be brought to life.
2. Send publishes the HTML as a sharable link. The listing's claim is that no hosting on Netlify, Vercel or S3 has to be managed, and that direct upload hosting on the consultant's own domain is available. A custom HTML template is another listed option, as is creating from mobile.
3. The link goes to the client. Send can notify the consultant in Gmail when the site is opened, according to the listing.
4. To see more about how the page is used, the consultant can turn to analytics, which the listing offers along with password protection.

The listing adds that Send can be used with Notion, Dropbox, Figma and Drive.